Aisha is rehearsing a Claude Code sign-in rollout. Her test login server runs on the loopback address of her own machine, the production login server turns down an extra verification step in the login exchange, and its certificate comes from the company's own certificate authority.

Claude apps gateway has a setting for each of these identity provider (IdP) cases.

For the test setup, an OpenID Connect (OIDC) issuer on loopback requires `CLAUDE_GATEWAY_ALLOW_LOOPBACK=1`. In production, the IdP must serve `/.well-known/openid-configuration` over HTTPS.

The step being refused is Proof Key for Code Exchange (PKCE). When an IdP rejects PKCE, Aisha sets `oidc.use_pkce: false`. The IdP must still support the authorization-code flow.

For the company-issued certificate, which is private public key infrastructure (PKI), she sets `oidc.ca_cert_pem`. The two `oidc` options go in `gateway.yaml`, the file the gateway reads at boot.